**Three users, three formats**

One user asks a Claude Fable 5.1 chat assistant to weigh several database options, and bullets are allowed because multifaceted content reads more clearly with them; a direct request for a list would qualify too. A second user explicitly asks for minimal formatting, so replies should always omit bullet points, headers, lists and bold emphasis. A third talks about a hard week, and that personal exchange belongs in plain prose, as do conversational and emotional ones. These are the three cases in the sample formatting rule that Anthropic suggests for Claude Fable 5.1 prompts.